**The `com.example.*/*` name format in the MCP Registry**

`com.example.*/*` is the name pattern for servers published with domain-based authentication to the official Model Context Protocol (MCP) Registry, currently in preview. In the pattern, `com.example` stands for the reverse-DNS form of the publisher's domain name, meaning the domain's labels written in reverse order. The server's name in `server.json` MUST follow this form whenever domain-based authentication is used. One example of such a name is:

```text
io.modelcontextprotocol/everything
```